One digital health company enters a funding search only on the user's specific request: Cerebral, which continues to operate but is described as having faced significant regulatory issues. In e-commerce, the omission is Temu, as its parent PDD Holdings is a very large public conglomerate and equity markets, rather than venture rounds, capture its funding activity. Both exclusions from the starter company lists are set out in `sector-seeds.md`, within the funding-digest skill of the S&P Global plugin.